**`tool_choice` values `any` and `tool` can reach the wait tool**

`tool_choice` forces tool use on the Claude Messages API, and it treats the wait tool of async tools like the request's other tools. With `any`, the forced call may be the wait tool. With `tool`, you can name the wait tool yourself. Claude normally calls this tool when it has nothing else to do or say until a slow call's result arrives. All of this holds only where the model and the thinking setting allow forced tool use.